**Keeping a host current with changing data**

Log tails, live dashboards and watched files keep changing after the host has read them. A Model Context Protocol (MCP) server that exposes such data as a resource can tell the client about a change by emitting `notifications/resources/updated`, which leads the host to read the resource again. Before sending that notification, the server must have declared `subscribe: true` among its capabilities. The `resources-and-prompts.md` reference of the `build-mcp-server` skill, in the `mcp-server-dev` plugin, calls this feature subscriptions.